Building an internal form that lets teammates set up long-term notes for their agents, Dana has to decide which inputs to mark as mandatory.

Her form calls the Claude API's Create a Memory Store endpoint, `POST /v1/memory_stores`, which makes a named container for agent memories. Only one body parameter is required: `name`, a string. The other two are optional: `description`, a string, and `metadata`, a map of string values. Dana therefore makes the name box mandatory and lets people skip the rest. The smallest valid body is:

```json
{"name": "x"}
```

Among the headers, `anthropic-version` and `anthropic-workspace-id` are both optional strings. The endpoint is in beta, though, so her backend must always send `agent-memory-2026-07-22` or `managed-agents-2026-04-01` in `anthropic-beta`.